A site reliability engineer is asked to get Claude Code cloud sessions running on a build server. He has a shell on the machine but no admin role in the company's claude.ai organization, and he is drafting a request to be promoted.

He can drop the request. In a Claude Code self-hosted environment (public beta on Team and Enterprise plans), sessions are executed by a runner, a process deployed on the organization's host. The runner and terminal steps need no claude.ai role at all. Someone who holds the Owner role creates the environment and hands him its secret, and he takes over from there using the manual setup steps, because the guided setup needs an Owner sign-in.

He doesn't need the admin UI to monitor progress either. Wherever a step checks status there, the runner's own log lines give the same signal.